During the access check for offering Enterprise Frontier Safeguards (EFS) on Claude Platform, an organization's history matters. If it currently has EFS just for the company's own use, or once did, the company needs confirmation that extending EFS to customers is allowed. That confirmation comes from the Anthropic account team, and the Anthropic sales team is the contact when the company has no account team.